**Q: My plan is one Claude message thread where turn one returns an invoice object and turn two returns a different schema. Can I switch the output format per turn?**

That won't work on a single thread. With the SDK helper for message threads (beta, header `message-threads-2026-08-12`), the structured output format is supplied when you create the helper, and no later turn can replace it. Pick the format up front.

Getting the parsed value depends on the language. Python and TypeScript call `thread.parse(...)`. C# creates the helper with `client.Beta.Messages.Thread<T>(...)`. Java creates it with `thread(...)` together with `outputConfig(MyClass.class)`.